**Letting the API handle the retry**

When a Claude model refuses a request, the retry on a different model can be performed by the API, with the application receiving a single response. The capability is in beta on the Claude API, and it is likewise in beta on Claude Models on Google Cloud (Anthropic managed). It goes by the name server-side fallback, and the beta header associated with it is `server-side-fallback-2026-07-01`.